# Worked example: reordering printer ink with Claude Duet and Link

Dana has a Max plan in the US and a US payment method. That makes her eligible for Link, Stripe's digital wallet, in Claude Duet, a research preview for Pro and Max plans in the US. Link isn't available in Claude, Cowork, or Claude Code for now.

**The request.** Dana types, "Reorder ink for the office printer." The task needs a payment and she hasn't connected Link, so Claude Duet suggests connecting it. She does so.

**The question.** Claude Duet finds the ink and asks Dana to approve the purchase. It is designed to ask before each purchase, and it has no way to pay with Link until she approves the maximum amount in the Link app.

**The approval.** Dana signs in to her Link account in the Link mobile app. She could have used app.link.com instead, and someone without a Link account can create one at this step. She then approves the Spend Request, which is the request for her approval of the payment.

**The payment.** Claude Duet pays with a one-time card scoped to that merchant and that amount. The card works for this ink order alone.

**The follow-up.** When the package arrives, one cartridge is damaged. Dana contacts the store, which is the right party for damaged or incorrect products. The store would also have been her contact for order status, delivery, a cancellation, a return, or a product refund.